**All my tools have Zod schemas. Do I still need to look at `stop_reason` in the streaming tool runner?**

Yes, because a tool input that was cut off can still pass schema validation. In the Claude TypeScript SDK's beta tool runner with `stream: true`, inspect `stop_reason` (why the turn ended) after each `messageStream.finalMessage()`. If the turn contains a tool call, stop on any value other than `tool_use` or `pause_turn`. Releases of `@anthropic-ai/sdk` before 0.121.0 run that turn's tools anyway, so the check has to happen inside your loop over the runner:

```typescript
for await (const messageStream of runner) {
  const message = await messageStream.finalMessage();
  const hasToolUse = message.content.some((b) => b.type === "tool_use");
  if (
    hasToolUse &&
    message.stop_reason !== "tool_use" &&
    message.stop_reason !== "pause_turn"
  ) {
    break;
  }
}
```